Agent Skills, a format for packaging instructions, scripts and resources for agents, was published by Anthropic as an open standard in December 2025. On October 22, 2026, Anthropic donated it to the Agentic AI Foundation under the Linux Foundation, where MCP, the agent connectivity standard, also sits. Anthropic believes that skills, like MCP, should be portable across tools and platforms, so that the same skill works in Claude or on other AI platforms.